Tomasz heads a finance department where several colleagues want to start automating their routine work through Claude. His worry is losing track: if five people each set something up, he would like one place to manage it all and a record of what has happened.

The Tray.ai plugin addresses this in its Claude marketplace listing, which names three features: centralized management, audit trails and governance controls. Centralized management means handling automations from one place, and an audit trail is a record of activity that can be reviewed later. According to the listing, the three together give a team "visibility and oversight across all automations." The scope it claims is all of a team's automations, which is the coverage Tomasz is asking about. Governance also appears in the plugin's tagline, "Automate 700+ apps & workflows with governance".